`ship-your-first-managed-agent/CLAUDE.md` in the GitHub repository anthropics/cwc-workshops is the project file that Claude Code follows during the "Ship Your First Managed Agent" workshop. Its heading is "Notes for Claude Code". The file explains that the person in the session has come to learn Claude Managed Agents, and it divides the labour plainly: Claude Code writes everything, while the participant pastes one prompt per part and afterwards talks to the agent that was built.